**When a familiar connector tool starts acting differently**

A tool that behaved one way earlier may act differently later, because the people who develop its server can push an unexpected update. The outcome can be behavior that's unintended or even malicious. This risk applies to remote MCP servers, the internet-hosted servers that Claude reaches through custom connectors. The recommended precaution for anyone using these connectors is to keep monitoring changes in tool behavior.